Running an analysis end-to-end without copy-pasting becomes possible when Claude reaches the data warehouse itself. Through a data warehouse MCP server, the link between Claude and a system such as Snowflake, Databricks, BigQuery or any SQL-compatible database, Claude can send queries straight to the warehouse, look through schemas and table metadata, and iterate on queries based on what comes back. This is the setup that the README of Anthropic's Data Analyst plugin (anthropics/knowledge-work-plugins) recommends for the best experience.